An extra field is enough to get a Safety Case response dropped under Enterprise Frontier Safeguards (EFS) on Amazon Bedrock. The bucket holder, who writes this JSON file after investigating transcripts flagged for possible misuse, can't add fields of their own and has to stay within the fixed set shown here:

```json
{"schema_version": 1, "case_id": "<id from the Case file>", "submitted_at": "2026-12-17T19:12:40Z", "determination": "no_violation", "policy_categories": [], "verdicts": []}
```

The permitted names are `schema_version`, `case_id`, `submitted_at`, `determination`, `policy_categories` and `verdicts`.